**Q: I assumed the yearly review in the scientific-problem-selection meta-framework only looks back at the current project. Does it go further than that?**

It goes further. The annual step belongs to the Living Documents Protocol, the maintenance schedule in Skill 9 of the scientific-problem-selection skill in Anthropic's bio-research plugin, and it has four parts. You complete a review of the workflow. You consider new projects, using fresh Skill 1 ideation, the stage that generates project ideas. You archive old project documents, and you extract the lessons learned. The same protocol also has monthly and quarterly routines, but considering new projects is listed only under the annual one.